**How do I ask Claude for several email addresses or a point in time?**

When a tool defined for the Claude Messages API needs multiple addresses in one argument, declare the property as a list and describe its elements: `{"type": "array", "items": {"type": "string", "format": "email"}}`. When it needs a moment in time, declare a formatted string: `{"type": "string", "format": "date-time"}`. Both are JSON Schema and go among the `properties` of the tool's `input_schema`. Anthropic's "Build a tool-using agent" tutorial uses the list form for the `attendees` field of `create_calendar_event` and the timestamp form for its `start` and `end` fields.